**What a hung upstream costs behind a Claude apps gateway**

An upstream can hang while the Claude apps gateway goes on sending pings to Claude Code. In that situation Claude Code may run as many as two streams, each lasting the whole time allowed on pings alone, before it stops trying to stream. At the default setting, with an upstream that isn't `provider: anthropic`, that means up to two streams of about 12.5 minutes each. Raising the limit lengthens both, so account for this doubled wait when choosing `CLAUDE_STREAM_IDLE_TIMEOUT_MS`.